"Exploring AI's Impact on Your Curriculum" is the exercise in the Claude Academy lesson "AI's impact and your discipline". It helps educators analyze systematically how AI affects their discipline and then articulate their own position, and it takes the form of a conversation with Claude. The estimated time is 10 minutes. That figure is just a reference, and educators are encouraged to take their time and make the conversation meaningful.